**Q: Code with Claude session on building a proactive agent workflow with Claude Code: what was it meant to cover?**

Its billing promised both a worked example and general lessons about routines, which it describes as turning Claude Code into a proactive teammate that reads a repository and opens a pull request. Attendees were told they would see one routine built end to end. They were also told they would learn the three kinds of decisions behind any routine, which the description lists as trigger, context and steering. Those decisions were presented as applying to every routine and not only to the one built during the session. The session's page on claude.com offers a recording to watch.